A program that only consumes MCP (Model Context Protocol) servers needs just the client side of the Rust SDK, plus a stdio transport to a child process. Cargo features express that choice: the defaults are disabled and the wanted pieces are listed by name. In the Rust client tutorial from docs version 2026-07-28, the `[dependencies]` table of `Cargo.toml` does this for the `rmcp` crate:

```toml
[dependencies]
rmcp = { version = "3.4", features = ["client", "transport-io", "transport-child-process"], default-features = false }
```